Starting a fresh integration with the Claude API? Attach its Developer API key to a person or a service account, because a key tied to an identity ends along with its owner. Skipping the link gives you a key that acts as no one and is confined to the workspace it was created in. That legacy type is the workspace key, and it results from selecting **Not linked** for the **Linked account** setting in the Claude Console.